# A short glossary for developers new to Claude Platform

Claude Platform gives programmatic access to the same Claude models used in claude.ai and Claude Code. Five terms come up early in most projects.

**App Attest.** The term appears in a release note about iOS and macOS apps. On January 5, 2027, apps on those two operating systems that use App Attest gained the ability to call Claude Opus 5.6 and the Claude Fable models.

**Effort.** This feature controls how many tokens Claude spends on a response. It is a trade-off with thoroughness on one side and token efficiency on the other, so a developer turns to it when answers should consume fewer tokens or more.

**MCP connector.** The connector links Claude to remote MCP servers so that Claude can call the tools those servers offer. Its benefit is that the developer does not run an MCP client.

**Microsoft Foundry.** This is the route to Claude for teams on Azure. Its endpoints are Azure-native, and charges are billed through the Azure Marketplace. The counterpart for Google Cloud customers is Claude Models on Google Cloud, which are operated by Anthropic or by Google and billed through Google Cloud.

**Workload Identity Federation.** Credentials on Claude Platform are chosen by where the code runs, and this is the method for code in CI or on a server with an identity provider. Two neighboring methods cover the other cases. Code on a developer's own machine authenticates by signing in with the CLI, and a Developer API key is for places where neither method works, such as a tool that needs a key.